The switch from `organization` mode to `rbac_groups` mode in the beta Claude Code Managed Settings API (Claude Enterprise organizations only) behaves differently once any RBAC Group has Claude Code managed settings. From that point, the switch no longer copies the organization settings into the default settings. Members who belong to no RBAC Group in `rbac_group_order`, the ordered list of groups with settings, then receive no settings at all, unless the default settings were set before the switch.